# Worked example: deleting scratch files when you run `/clear` in Claude Code

A developer keeps temporary notes in files named `/tmp/claude-scratch-*.txt`. She wants them removed when she runs `/clear` in Claude Code, and kept when she exits normally. A hook, which is a shell command that Claude Code runs on a lifecycle event, can do this if its `matcher` field picks the right occurrences of the event.

**Choosing the event.** Three lifecycle events look like candidates, and each one matches on a different field:

- `SessionStart` filters on how the session started: `startup`, `resume`, `clear`, `compact` or `fork`.
- `SessionEnd` filters on why the session ended: `clear`, `resume`, `logout`, `prompt_input_exit` or `other`.
- `Setup` filters on which CLI flag triggered setup: `init` or `maintenance`.

She picks `SessionEnd`, whose `clear` reason is set when `/clear` runs.

**The configuration.**

```json
{
  "hooks": {
    "SessionEnd": [
      {
        "matcher": "clear",
        "hooks": [
          {
            "type": "command",
            "command": "rm -f /tmp/claude-scratch-*.txt"
          }
        ]
      }
    ]
  }
}
```

This hook fires on `/clear` only. Normal exits leave the files in place.

**Extending the idea.** If she later wants a hook around compaction, she would use `PreCompact` or `PostCompact`, where the matcher describes what triggered compaction: `manual` or `auto`. For a hook tied to a subagent (which runs a task in an isolated context), `SubagentStart` and `SubagentStop` match on agent type. Both accept the same values: `general-purpose`, `Explore`, `Plan`, or the name of a custom agent.